Odile runs IT for a small architecture firm that uses Claude Desktop on a third-party (3P) deployment. The partners want Claude to read their Outlook calendars and GitHub issues, and she has started pricing a virtual machine to host the connector software.

She can drop that plan. Claude Desktop on 3P ships with built-in connectors, which are copies of some MCP servers bundled inside the app itself. An MCP server gives Claude tools for reaching an outside service. Odile has nothing to install or host: she adds an entry to the `managedMcpServers` setting in the managed configuration, that entry activates the bundled server, and the app runs it. Microsoft 365 and GitHub are both among the bundled servers. Each one requires a Claude Desktop version that includes it, so devices on older versions need an upgrade first.